**When the record goes immediately**

Two statuses of a customer-owned Amazon S3 bucket let Anthropic drop its record without delay: `pending_configuration` and `available`. What disappears is the record, which isn't the bucket. Under Enterprise Frontier Safeguards (EFS), a beta feature, that record is called the External Storage, and its ID begins with `estrg_`. From Python, the Admin API delete is `client.beta.organization.external_storage.delete`:

```python
client = anthropic.Anthropic()

deleted = client.beta.organization.external_storage.delete(
    "estrg_01SDCCSbTxrXDpWc1phhtcfK"
)

print(f"id: {deleted.id}")
```